**Q: The slow job finally finished. Which message carries its result? I keep seeing different placements for async tool results on the Claude Messages API.**

The placement follows from what Claude (for example `claude-opus-5-6`) did in its previous response, after your `status: "running"` result:

- **It called `wait`.** Send the job's result together with the result for `wait`.
- **It called other tools.** Answer those as usual, and put the finished result in the next message that you send.
- **It ended its turn.** Send the result in a new `user` message.

The first case looks like this:

```json
{ "role": "user", "content": [
  { "type": "tool_result", "tool_use_id": "toolu_02", "content": "A result arrived." },
  { "type": "tool_result", "tool_use_id": "toolu_01", "content": "227 passed, 1 failed: test_login" }
] }
```

Here `toolu_02` is the `wait` call and `toolu_01` is the slow call.